**Q: We run Claude Desktop as a third-party deployment and cap tokens per user. Can everyone's count reset when a new month starts?**

Yes. Claude Desktop v20.24353.0 (2027-01-05) added `inferenceTokenWindowPeriod` for third-party (3P) deployments. With the value `monthly`, every user's token count restarts on the first day of each calendar month, in UTC.

The setting doesn't work alone: it also needs `inferenceMaxTokensPerWindow` and `inferenceTokenWindowHours`. For older versions of the app, set the hours to 720.

Two warnings came with the release. Linux devices had to be updated before any new setting was deployed. And at that release, `inferenceTokenWindowPeriod` was not yet to be added to a Claude apps gateway's configuration, because the gateway then didn't start.